**`authorization_grant_profiles_supported` and `grant_types_supported` for ID-JAG**

`authorization_grant_profiles_supported` and `grant_types_supported` are the two metadata fields in which an MCP (Model Context Protocol) Authorization Server advertises support for the Enterprise-Managed Authorization extension. Each field gets one added value:

* `authorization_grant_profiles_supported`: add `urn:ietf:params:oauth:grant-profile:id-jag`
* `grant_types_supported`: add `urn:ietf:params:oauth:grant-type:jwt-bearer`

ID-JAG stands for Identity Assertion JWT Authorization Grant, the token that the enterprise identity provider issues and that the MCP client exchanges at the Authorization Server for an access token.